**Why there is no input schema to write for desktop control**

A developer who has defined tools for the Claude API may look for a place to describe the arguments of a click or a keystroke. No such description is required, and the existing one cannot be changed: the input schema for desktop actions is part of Claude's model itself. Your work goes into code that carries out the actions Claude requests. This design is called a schema-less tool, and it is how Claude Platform implements the computer use tool, declared as `computer_toolset_20260801` in `tools`.